# Questions and answers: who changes what for a Claude Tag channel

Claude Tag brings Claude into Slack, and each channel has a Configure page on claude.ai, opened from the **Configure** link in the footer of Claude's channel replies.

**An admin edited the instructions in admin settings. Must someone copy them to the Configure page?**
No. The **Channel instructions** field on the channel's page in Claude Tag admin settings and the Configure page write one set of instructions. Whichever place you edit, the change is visible in the other.

**Why does a colleague see more editable cards than I do?**
Your colleague may be a channel manager, a role available on the Enterprise plan. For the channels assigned to them, managers get a card for the default model on the **General** tab, plus **GitHub repositories** and **Access bundles** cards on the **Tools and access** tab.

**Who appoints channel managers?**
An Owner can. So can a Claude Tag admin, but only when that admin's role also has **Identity & Access** set to **Can manage**.

**Do my own claude.ai connectors become the channel's connections?**
They don't. Sessions in a channel run on the connections an admin attached. Claude can draw on your personal connectors in the channel for your own tasks after you give it permission.

**Can a spend limit be set from the Configure page?**
Spend limits, including per-channel ones, are on the usage page at `claude.ai/admin-settings/usage/claude-tag`, which an admin changes. That page isn't available when the organization bills through a reseller.